Claude Code offers two ways to remove the skills it ships with, such as `/batch` or `/claude-api`, depending on how many you want gone. Hiding just one takes an entry with the value `"off"` for that skill in `skillOverrides`, as in `"doctor": "off"`. Switching off bundled skills as a group, though `/doctor` can still be typed afterward, takes setting `disableBundledSkills` to `true`.